A stable, server-defined order is what you get when retrieving the memories (path-addressed text documents) of a Claude Managed Agents memory store, a beta feature. The choice between the `managed-agents-2026-04-01` and `agent-memory-2026-07-22` beta headers changes neither that order nor the effect of `path_prefix` and `depth`. This equivalence applies to `GET /v1/memory_stores/{memory_store_id}/memories`. The headers remain alternatives: a request with both fails with `400`, and `agent-memory-2026-07-22` must not be sent on Amazon Bedrock.